"The founder's playbook: Building an AI-native startup," published by Anthropic, describes a change in how founders spend their time. Historically, it says, most of that time went to execution: writing code, managing people and handling day-to-day operational work. In an AI-native startup, the role becomes much less individual contributor and much more orchestrator of agents, meaning specialized AI assistants. The founder's attention moves to higher-order work, which is generating ideas and directing the AI agents, tools and whatever small team exists to carry those ideas out.